**How to Build the DCF Sensitivity Heatmap (chart_28)**

These steps follow the example code in Task 4 of the initiating-coverage skill, found in the equity-research plugin of Anthropic's `anthropics/financial-services` repository. The chart shows how a discounted cash flow (DCF) price per share shifts with two inputs: the weighted average cost of capital (WACC) and the terminal growth rate.

**1. Load the matrix into pandas.** WACC values become the rows, which run along the y-axis. Terminal growth rates become the columns, along the x-axis. The figure measures 8x6.

```python
df = pd.DataFrame(dcf_sensitivity,
                  index=[f'{w}%' for w in wacc_values],
                  columns=[f'{g}%' for g in terminal_growth])

fig, ax = plt.subplots(figsize=(8, 6))
```

**2. Draw it with seaborn.** `annot=True` with `fmt='d'` prints each price as an integer in its cell, and `RdYlGn` is a red-yellow-green color scale. The limits 35 and 95 go with the sample data.

```python
sns.heatmap(df, annot=True, fmt='d', cmap='RdYlGn',
            cbar_kws={'label': 'Price per Share ($)'},
            linewidths=0.5, linecolor='white',
            ax=ax, vmin=35, vmax=95)
```

**3. Label the axes and title.** Axis labels are bold 12-point and the title is bold 14-point with `pad=20`, the same formatting as on the skill's two mandatory revenue charts. The title reads "Figure 28 - DCF Sensitivity Analysis ($/share)". Calling `plt.yticks(rotation=0)` keeps the WACC labels horizontal.

**4. Add the attribution line.** It is 9-point gray italic text. The revenue charts word it "Source: Company data, [Firm] estimates", while the heatmap uses a shorter template:

```python
fig.text(0.12, 0.02, 'Source: [Firm] estimates',
         fontsize=9, style='italic', color='gray')
```

**5. Save the file** as `chart_28_dcf_sensitivity_heatmap.png`.